**Commit history of a small Python executor for Claude computer use**

Four commit messages show how one executor for `computer_toolset_20260801` grew. The executor is the application code that runs the member tool calls Claude makes through the Claude API.

**Commit 1: Select computer calls from the response**

```python
for block in response.content:
    if block.type != "tool_use" or block.toolset_name != "computer":
        continue
```

A call counts as ours only when it is a `tool_use` block with `toolset_name` equal to `"computer"`. The `continue` discards everything else, which holds up because no other tool is declared. Whoever adds the bash tool or a custom tool must route those calls here.

**Commit 2: Dispatch on the member name**

```python
def handle_computer_action(name, tool_input):
    match name:
        case "screenshot":
            return capture_screenshot()
        case "left_click":
            return click(tool_input.get("coordinate"))
        case "type":
            return type_text(tool_input["text"])
    raise ValueError(f"Unknown or unimplemented member: {name}")
```

Three of the 17 members are covered so far, and `type` takes its string from `tool_input["text"]`. Anything unmatched falls through to the `ValueError`.

**Commit 3: Answer `screenshot` with an image block**

```python
def capture_screenshot() -> list[ImageBlockParam]:
    return [
        {
            "type": "image",
            "source": {
                "type": "base64",
                "media_type": "image/png",
                "data": PLACEHOLDER_PNG,
            },
        }
    ]
```

`PLACEHOLDER_PNG` is temporary base64 data. It must be replaced with a PNG captured from the actual screen.

**Commit 4: Store handler output without converting it**

```python
result["content"] = handle_computer_action(block.name, block.input)
```

Here `result` is the `tool_result` dictionary for the block. The `click` and `type_text` handlers return brief strings such as "clicked at (64, 90)" or "typed: hello", and `capture_screenshot` returns an image list. Both forms are valid as `content`, so one assignment handles them.